An MCP server whose tools only wrap API endpoints falls short of what Anthropic's mcp-builder skill asks for; the tools should enable complete workflows. Their names should also reflect the natural subdivisions of a task. A developer is told to ensure both points before finalizing a Python MCP server implementation, and the skill's Python guide lists them in its quality checklist under Strategic Design.